A machine learning team wants its lab assistant, running on Claude Fable 5.2, to clear out abandoned training checkpoints after someone signs off. A nervous researcher once wrote "never delete files" in the agent's instructions, meaning "be careful". Now the agent leaves cleanup out of its work altogether.

Claude Fable 5.2 treats an instruction containing "never" as absolute, so any exception has to be stated explicitly. When the model should keep responsibility for an action, the rule should describe the condition for doing it. Here the team replaces the old line with:

```text
ask for approval before deleting files
```

This wording leaves deletion as the model's job, subject to approval. The team makes the change in new conversations only. Because deletion can be irreversible, it also keeps its own confirmation step instead of relying on the prompt alone.